**Q: I log message counts and input tokens for every turn. What does a compaction event look like in those logs?**

Look for the message count collapsing to 1, with input tokens dropping alongside it. The November 24, 2025 Claude Cookbook run of SDK-based context compaction, which uses `compaction_control` in the Anthropic Python SDK (0.74.1 or later) to replace history with a summary, logged this around its second compaction:

```
Turn 24: Input=  4,914 tokens | Output=  160 tokens | Messages=15
Turn 25: Input=  2,077 tokens | Output=  496 tokens | Messages= 1
```

Fifteen messages became one summary message, and per-turn input fell from 4,914 tokens to 2,077. This log comes from SDK-based compaction; on Opus 4.6, server-side compaction is the recommended option.